**Q: We committed an `.mcp.json` to the repo that Claude clones in Claude Tag, so I figured it would find our MCP server automatically. It doesn't. Is the file broken?**

The file's location is the problem. Claude Tag doesn't load an `.mcp.json` that's checked into a repository Claude clones. It loads the file only when it's part of an attached plugin. Add a plugin whose `.mcp.json` points at the server URL, from your organization's library or skills repository, and then add a custom connector with a credential for the server's host where the plugin applies. If the server works with a sign-in or fixed headers, the **MCP Connector** credential type connects it without a plugin.